Three questions decide whether paying for an early prompt cache write on the Claude API makes sense. Is someone waiting on the first response, as in a chat or voice product? Does the shared prefix take noticeably long to write when the cache is cold? Is there a point ahead of traffic to make the call, such as worker boot, app startup, just after a deploy or the opening of a scheduled window? A single "no", as with a background job, rules it out. Three yeses justify a pre-warm: a `max_tokens: 0` request that buys lower time to first token.